**Q: What fields come back from `claude plugin marketplace list --json` in Claude Code? Can I count on `url` always being there?**

You can't, because several fields depend on the source type. The output is an array holding one object per marketplace, and all of these fields are strings:

- `name`: the marketplace's name.
- `source`: `github`, `git`, `url`, `directory`, `file`, or `claudeai`.
- `repo`: `owner/repo`, for `github` only.
- `url`: the clone or fetch URL, for `git` and `url` only.
- `path`: the local path, for `directory` and `file` only.
- `ref`: the pinned branch, tag, or commit SHA, for pinned `github` and `git` sources only.
- `installLocation`: where Claude Code cached the marketplace. Added claude.ai marketplaces don't have it.